On Monday morning, the Windows test machine at a logistics firm is still busy, though nobody has used it since Friday. Keith, the IT technician, finds a development server running under the account of a programmer who had Claude working there and closed the session before the weekend.

That work was a Claude Desktop SSH session, which runs Claude Code on a remote machine. On a Windows remote machine, programs that Claude Code started can keep running after the session ends. The helper program that Claude Desktop installs with Claude Code by default, found in `~/.claude/remote/`, doesn't stop on its own.

After a session ends on a Windows remote machine, Keith should check two things: leftover programs that Claude Code started, such as that development server, and Desktop's helper, which he can expect to find still running.